**Questions and answers: state and change tracking on Anthropic telemetry destinations**

These answers concern OpenTelemetry destinations as read by the `anthropic_telemetry_destination` data source in Anthropic's Terraform provider, `anthropics/anthropic`, which is in public beta.

**What does `state` report?** It says whether the destination receives deliveries, through a nested `enabled` or `disabled`.

**Can Terraform switch a destination from disabled to enabled?** Terraform does not change `state`. After the API disables a destination, the way to enable it again is through the Console or the API.

**Doesn't `terraform apply -replace` solve that?** It does yield an enabled destination. The catch is that it deletes the old destination before the new one exists, so export stops if the API refuses the new one.

**What does `updated_at` measure?** It holds the time of the last change to the destination's configuration or state.

**Do delivery successes and failures move it?** They do not. Changes to `delivery_health`, the attribute with the most recent delivery results, leave `updated_at` as it was.

**Does resending the same header value count as a change?** Yes. Any update that sets a header value changes `updated_at`, even when the value matches the previous one.

**How do workspace changes affect it?** That depends on how the change is made. An update that changes the destination's workspace list moves `updated_at`. Adding or removing a single workspace on the list does not, so the timestamp cannot be relied on to reveal every change in workspace coverage.